**Briefing for buyers and administrators: Zoom Agentic Search**

**Category.** Zoom Agentic Search appears on the Claude Marketplace as AI enterprise search, labeled "Powered by Claude." Its purpose is to supply grounded answers from a user's conversations and enterprise knowledge, and it delivers them directly within Claude.

**Search scope.** Two bodies of material can be searched from a single place: the user's Zoom conversations and the data sources that have been connected. The listing presents this capability under the heading "Search across sources."

**Access and control.** The listing describes the product as "Permission-aware by design." It makes two statements under that phrase. Retrieval, the step that fetches material for an answer, respects the permissions a user already holds. Retrieval also comes with admin controls.

**Purchasing.** Zoom Agentic Search is available through the Claude Marketplace. An organization that has an existing Anthropic commitment can apply that commitment to the purchase. The listing carries a "Request to buy" option, and it invites organizations to contact the team to find the right path for them.

**Points to confirm internally before a request**
- whether the organization holds an existing Anthropic commitment that it wants to apply
- which data sources it would want searched alongside its Zoom conversations